`capabilities` is the `DiscoverResult` field that describes what a Model Context Protocol (MCP) server supports, such as tools, resources and prompts. `DiscoverResult` is the data type a server returns for `server/discover` in specification version 2026-07-28. The specification's example shows a server that declares tools and resources, each as a key with an empty object:

```json
"capabilities": {
  "tools": {},
  "resources": {}
}
```